Deleting a single version of a skill on Claude Platform on AWS counts, for IAM purposes, as updating the skill. A call to `DELETE /v1/skills/{id}/versions/{version}` is not authorized by `DeleteSkill`, and a new version sent to `POST /v1/skills/{id}/versions` is not authorized by `CreateSkill`. A release pipeline that publishes and prunes versions needs one action for both jobs: `UpdateSkill`, in the `aws-external-anthropic` namespace.